An architect sketching a fleet-maintenance tool has two columns on a whiteboard, one for deployment tooling and one for the Java service. She needs to decide which column defines the AI mechanic's assistant, which column updates it, and which one runs it when a truck reports a fault.

Claude Managed Agents has a recommended split that fills in both columns. The `ant` CLI owns the control plane, meaning the creation and updating of agents and environments. Those are kept as version-controlled files and synced with `ant apply`. Application code owns the data plane, meaning the sessions that do the work.

In her design, the Java service holds the stored agent ID and calls `client.beta().sessions().create(...)` with it for each fault report. Changes to the assistant's definition go through the files and the CLI. In-code creation through the beta Java API remains available when provisioning must be programmatic.